Deployments of Claude Code that already send prompt content to their OpenTelemetry logs begin receiving the model's response text as well once they upgrade to 2.1.193. This happens because an unset `OTEL_LOG_ASSISTANT_RESPONSES` takes its behavior from `OTEL_LOG_USER_PROMPTS`. Setting `OTEL_LOG_ASSISTANT_RESPONSES=0` preserves prompts-only logging, while `OTEL_LOG_ASSISTANT_RESPONSES=1` lifts the redaction on responses. The log event carrying that text, new in 2.1.193, is named `claude_code.assistant_response`.